A hospital quality analyst has a discharge summary that runs to many pages, and she worries that an automated reader might cover the first half and quietly skip the rest. The clinical-note-extract skill in Anthropic's anthropics/healthcare GitHub repository addresses this in its extraction step. Claude is told to read the full note once and to note any section headers, such as HPI, PMH, Medications or Assessment/Plan. Those headers become `location` hints, the field that records where in the note a value was found. If the note is very long and cannot be held reliably, Claude is to say so in the output `flags` and then process it section by section. The skill's instruction is to "**never** silently process only part of it," so a long note should be both flagged and fully covered.